**The values `"global"` and `"us"` in the Workspaces API**

Two strings make up the full set of choices for an allowed inference geo in the Claude platform's Workspaces API. One of them is `"global"`, and the other is `"us"`. Code that handles this type has these two cases to cover. The type that holds them is named `AllowedInferenceGeo`, and the API reference writes it this way:

```
AllowedInferenceGeo = "global" or "us"
```